A Claude Code hook meant only for git commands does not have to run on unrelated commands. Since version 2.1.85, released March 26, 2026, a hook can carry a filter expressed in the same syntax as permission rules, such as `Bash(git *)`. Filtering this way cuts the overhead of spawning processes, and the filter goes in the hook's `if` field.